**`json!` value to `output_config`: what goes in between?**

*Claude Rust SDK. I have a plain JSON schema and a request builder. How do they connect?*

Two types sit between them. `JsonOutputFormat::new()` accepts the schema as a `serde_json` value and creates the format for structured outputs, the feature that makes Claude's reply follow your schema. `OutputConfig::new().format(format)` wraps that format, and the builder's `.output_config(...)` method takes the result.

```rust
let format = JsonOutputFormat::new(json!({
    "type": "object",
    "properties": {
        "city": { "type": "string" },
        "in_stock": { "type": "boolean" },
    },
    "required": ["city", "in_stock"],
    "additionalProperties": false,
}));

let params = MessageCreateParams::builder()
    .model(Model::ClaudeOpus5_6)
    .max_tokens(1024)
    .messages([MessageParam::user("The Lisbon store has the item in stock.")])
    .output_config(OutputConfig::new().format(format))
    .build();
```

Every object in the schema needs `additionalProperties` set to `false`, and unsupported schema features return a 400 error.